**Q: I think the token for our Claude Platform MCP tunnel leaked. What do I do, and in what order?**

MCP tunnels on Claude Platform (research preview) have one response sequence for a suspected compromise of the tunnel token, the TLS keys or the proxy host:

1. Stop the tunnel stack.
2. Detach the upstream MCP servers, the servers behind the tunnel.
3. Archive the tunnel, which invalidates its token.
4. Report the suspected compromise to Anthropic support.
5. Re-provision a fresh tunnel and rotate any OAuth tokens that the affected MCP servers issued.
6. Inspect the proxy, cloudflared and MCP server logs for the window of suspected compromise.

The log review comes before service is restored, so finish it before bringing the new tunnel online.